**Why preserved turns are edited before they are reinserted**

A summary paraphrases. When a user of a contract-drafting chat says "change the second clause you just wrote", the exact text of the previous reply matters. Threshold compaction, a beta feature of the Messages API, covers this case through `"pause_after_compaction": True` in the `compact_20260112` edit: the application places the recent turns after the `compaction` block that carries the summary. A chat that can proceed on the summary alone omits the flag and leaves its message list as it is.

With the pause set, rebuilding happens in only one of three situations. A response without a `compaction` block is simply the reply. A block with a summary leads to a rebuilt history and a second request. A block whose `content` is `None` leads to a second request with the complete history.

In the rebuilding case, one kind of content is not copied as it stands. Claude produced its thinking blocks against the full conversation. After a summary stands in for that conversation, models with preserved thinking find that those blocks fail the prefix check, which can end in a 400 error. In Python, the preserved messages can be prepared like this:

```python
preserved_messages = [
    {
        **message,
        "content": [
            block
            for block in message["content"]
            if block.type not in ("thinking", "redacted_thinking")
        ],
    }
    if message["role"] == "assistant"
    else message
    for message in messages[-3:]
]
preserved_messages = [
    message for message in preserved_messages if message["content"]
]
```

Text and tool blocks are unchanged by the first expression. The second removes an assistant turn that has no content left.